A developer building a trip-planning assistant has a backend function that looks up current weather, and she wants Claude to be able to ask for it mid-conversation. In the Claude API, this is a user-defined tool. Each one needs three parts: a `name`, a `description`, and an `input_schema`, which holds a JSON Schema for the inputs.

```json
{
  "name": "get_weather",
  "description": "Get current weather for a location",
  "input_schema": {
    "type": "object",
    "properties": {
      "location": {
        "type": "string",
        "description": "City and state, e.g., San Francisco, CA"
      },
      "unit": {
        "type": "string",
        "enum": ["celsius", "fahrenheit"],
        "description": "Temperature unit"
      }
    },
    "required": ["location"]
  }
}
```

Here the schema is an object with two string properties. The `location` is mandatory because it appears in `required`, while `unit` is optional and limited to two values. Claude reads the description to decide when the weather tool applies.